**Export** saves a design or deck from Claude Desktop on third-party (3P) as a file; users open the item and click it. Designs export to HTML, PDF, and PNG, and **Entire project (.zip)** exports a design's pages, files, and uploads. Decks export to PowerPoint, PDF, and HTML, and in version 6.28899.2 or later a slide can also be exported as PNG. A design can't be exported to PowerPoint, and neither designs nor decks can be sent to Google Slides.